Telling a consent problem from a policy problem in Claude for Intune, Anthropic's managed iOS app for Enterprise organizations using Microsoft Intune, depends on whether any sign-in entry failed. If every one succeeded, examine the app-protection policy. If one failed for the "Microsoft Mobile Application Management" resource, suspect admin consent or a Conditional Access policy. These entries appear in the Microsoft Entra admin center, filtered to the application "Claude for Intune (Public)," under "Sign-in logs" and then "User sign-ins (non-interactive)."